Will a newer Claude model shrink the bill for a veterinary appointment-notes assistant, or mainly improve its answers? The clinic software team has an eval but money for very few runs.

One bounded probe answers this. A model × effort cost walk on the Claude API tests cells, each a model tier paired with an effort level, against a quality floor registered beforehand. Its entry cell is the highest cost-plausible new-generation tier at low effort, and that cell's result reveals the regime. On a measured ordinary-workload eval the entry cell passed at low effort. On a measured frontier-hard eval it failed the floor. The regime decides whether upgrading acts as a cost lever or a quality lever.

The team should fix the floor, run the entry cell, then step down a tier on a pass or up in effort on a fail. Results inside the eval's noise get re-run first.